**I assumed view-only access in Claude Docs stops people from downloading a copy. Is that right?**

That assumption is mistaken. For most docs you share, people can export at any access level, so a Viewer (read only) or a Commenter (read and comment) can take a copy just as an Editor can. This also applies to people you invite from outside your organization. The difference is a confirmation step: Viewers, Commenters, and anyone from outside your organization are asked to confirm each export. Don't count on a lower access level in Claude Docs to keep a shared doc from being exported.